**How is the prospect-intake analyst handoff in Claude for Financial Advisors organized?**

It has three numbered sections. In Anthropic's Claude for Financial Advisors plugin, the handoff template is an internal document for the analysts who build a prospect's full proposal, and its headings run in this order:

```
## 1. Per-Account Line Items
## 2. Data Quality Flags
## 3. Inferred vs. Read
```

Per-Account Line Items lists each account with its holdings. Data Quality Flags records problems such as an illegible scan or a stale statement date. Inferred vs. Read states where each figure came from: a file, a tool's record of a conversation, or an inference.